**`mouse_move` (browser toolset, Claude beta Messages API)**

`mouse_move` is one of the tools in the Claude beta Messages API's `browser` toolset. It moves the pointer to a viewport coordinate and does not click. Its input type is `BetaBrowserMouseMoveInput`, and a call to the tool is described by a `BetaBrowserMouseMoveToolUseBlock`, an object with `type: "tool_use"` that also holds these fields:

```
input: BetaBrowserMouseMoveInput
name: "mouse_move"
toolset_name: "browser"
```